In a Python genealogy research assistant, the first backup model is configured to drop `speed`, and the developer assumes that the second backup inherits the change. It doesn't.

The beta client-side refusal fallback middleware builds every retry from the original request plus exactly one entry of the fallback list. Entries never accumulate.

```json
[
  {"model": "<first backup>", "speed": null},
  {"model": "<second backup>"}
]
```

A field with a value replaces the request's value, as `model` does here. A field set to `null` is removed, so the first retry has no `speed`. A field left out keeps the request's value, so the second retry sends the original `speed` again unless its entry also sets `null`. Inside `output_config`, these three rules apply to each subfield separately.

For streamed requests, Python, Go and PHP apply all entry fields, while TypeScript, C#, Java and Ruby apply only `model` and `speed`.